# Postmortem: the `max_tokens=1` that survived a port to `claude-opus-5-6`

**Setup.** In this hypothetical case, a flashcard grader asked multiple-choice questions through the Claude Messages API. On `claude-opus-4-5-20251101`, it closed `messages` with the prefill `{"role": "assistant", "content": "The answer is ("}` (a final `assistant` message that Claude continues) and set `max_tokens=1`. The reply's `text` was a lone letter such as `C`, and `stop_reason` read `max_tokens`. The grader counted that stop reason as success, since one token was the whole answer.

**The port.** `claude-opus-5-6` doesn't accept a prefill, so the team removed it. A system prompt now told Claude to work the answer out in its thinking and to reply with nothing but the letter, in plain text. The one-token limit was left in place.

**What went wrong.** Thinking tokens count toward `max_tokens`. A response that stops with `max_tokens` might contain no `text` block, and the grader found no letter to score.

**Fixes.**

- The limit became `1024`.
- When a reply fails the letter check, the grader reads `stop_reason`. For `max_tokens`, it raises the limit and resends. For `refusal`, Claude declined to respond, and the request can be retried on another model. For anything else, it sends the request again or reports the failure.

**A billing surprise.** After the fix, `thinking` blocks arrived with `"thinking": ""`, and one engineer concluded that the thinking was free. The field is blank because the request doesn't ask for a summary of the thinking, and the thinking is still billed as output. As a point of comparison, a sample `claude-opus-5-6` reply consisting of the letter `C` counted 31 output tokens. A lower effort level reduces that usage.